**When a progression lookup comes back empty**

An empty result from a progression lookup tells something about the retrieval and nothing about the mathematics. For that reason the teacher guide gives whatever prerequisite and next-step routing is available and leaves the gap unmentioned. The same silence covers origins generally: rows for distractors, the incorrect answer choices, carry neither a `KG` nor a `Training` badge, there is no Source column, and the meta block and callouts have no badges. Every row is still shaped by retrieved data. This ban on provenance talk applies to the student and teacher files of Anthropic's `k12-check-for-understanding` skill (anthropics/k12-teacher-skills).